**I assumed that sending the setup request twice for one Slack channel would be rejected as a duplicate. Is that wrong?**

Yes. With the Claude Tag API (in beta, and offered only to Claude Enterprise organizations), a setup request for a channel that is already set up behaves as an update. The errors you get back are therefore an update's errors, so your error handling should expect those on a repeat call.

If the API refuses such a request, the channel keeps what it had stored. One exception exists: the reply mode exception, which applies after a `409` response. This differs from first-time setup, where a refused setting leaves a newly set-up channel with nothing stored.